# Refactoring note: one `send` function for first requests and fallback retries

Our Python code had two near-identical calls to the Claude API: one for the first request and one for the retry after a refusal. They are now a single function, shaped like Anthropic's fallback credit recovery example.

```python
client = anthropic.Anthropic()

def send(
    model: str, messages: list[BetaMessageParam], token: str | None = None
) -> BetaMessage:
    return client.beta.messages.create(
        model=model,
        max_tokens=1024,
        cache_control={"type": "ephemeral"},
        messages=messages,
        fallback_credit_token=token or anthropic.omit,
        betas=["fallback-credit-2026-07-01"],
    )
```

The expression `token or anthropic.omit` makes the merge possible. With no token, `anthropic.omit` removes the parameter from the request, which suits both the first call and a tokenless retry.

The third argument affects the bill. Fallback credit charges a retry on another model at cache read prices when the retry redeems the refusal's token, and those prices are not the same across models. A retry made with `None` abandons the credit and costs the normal price.

Call sites match the example: `send("claude-opus-5-5", messages)` for the first request, `send("claude-opus-4-8", retry_messages, retry_token)` for each retry, and `print(response.model)` at the end to reveal which model gave the final answer.

Fallback credit is in beta, which is why every call carries the `fallback-credit-2026-07-01` header through `betas`. Its supported models are:

- Opus: claude-opus-5-6, claude-opus-5-5, claude-opus-5
- Sonnet: claude-sonnet-5-6, claude-sonnet-5-5
- Fable: claude-fable-5-2, claude-fable-5-1, claude-fable-5
- Mythos: claude-mythos-5-2, claude-mythos-5-1